**Q: A colleague told me the single-cell-rna-qc skill is only for Claude Code. I mostly work in Claude.ai. Am I out of luck?**

No, your colleague has only half the picture. The single-cell-rna-qc skill, which lets Claude run quality control on single-cell RNA-seq data, can be used in both Claude Code and Claude.ai. It comes as a ZIP file that you download, and the two products handle that file differently. For Claude Code, you unzip it on your own computer into a folder named `single-cell-rna-qc` inside `~/.claude/skills/`. For Claude.ai, you upload the skill zip file itself. An individual user can do the upload, and on Team and Enterprise plans an Organization Owner can upload it for the organization.